**Q: When my Python agent fails, I see `is_error=True` on the result, but I'd like to log which HTTP error came back from the API. Do I have to parse error text?**

No parsing is needed. Version 0.1.76 of the Claude Agent SDK for Python added `api_error_status: int | None` to `ResultMessage`. It surfaces the HTTP status code from failing API calls, for example 429, 500 or 529, and it was provided as a safe-to-log field for classifying API failures when `is_error=True`.

The type allows `None`, so check for that before branching on the number:

```python
from claude_agent_sdk import ResultMessage

def log_failure(result: ResultMessage) -> None:
    if result.is_error and result.api_error_status is not None:
        print("API failed with HTTP", result.api_error_status)
```